A game studio's tools engineer wrote a Claude Code hook, a command that runs on an event in a session. It breaks on one artist's laptop because the project folder has a space in its name. He has been piling on quotes and backslashes in the command string to get the path through the shell intact.

The exec form of a hook avoids the shell altogether. Claude Code 2.1.139, dated May 11, 2026, added a hook field with this shape:

```
args: string[]
```

With `args`, an array of strings, Claude Code spawns the hook command directly without a shell, so path placeholders never need quoting. The engineer can move the arguments into that array, put the path placeholder in as its own string, and delete the escaping he added.